# How to start a 1M-context session and log its credential source (TypeScript Agent SDK)

These steps use the Claude Agent SDK for TypeScript, installed with `npm install @anthropic-ai/claude-agent-sdk`.

**1. Choose the model.** A 1M-token context window is selected through the `model` option. `claude-opus-5-5` is an example of a model that has the window by default, and its sessions compact near 400K tokens by default. For a model that offers a `[1m]` variant, pass the variant's name, as in `claude-opus-4-6[1m]`.

**2. Run the query and watch for the init message.** The `SDKSystemMessage` init message includes `apiKeySource`, which tells you where the key for the session's requests came from.

```typescript
import { query } from "@anthropic-ai/claude-agent-sdk";

for await (const message of query({
  prompt: "Hello",
  options: { model: "claude-opus-4-6[1m]" },
})) {
  if ("apiKeySource" in message) {
    console.log(message.apiKeySource);
  }
}
```

**3. Interpret the logged value.** Claude Code reports one of four strings. `ANTHROPIC_API_KEY` points to the environment variable, and `apiKeyHelper` points to the output of your `apiKeyHelper` command. `/login managed key` is the key that Claude Code saved when you logged in with a Claude Console account. `none` indicates a session without an API key, one that authenticates through something else such as a cloud provider, a bearer token or a claude.ai login.

**4. Keep betas in their own option.** Beta features are enabled with `betas`, a different option from `model`. The `SdkBeta` type lists what is available there, and it holds a single string:

```typescript
type SdkBeta = "context-1m-2025-08-07";
```